**Q: So when I differentiate a math lesson with `k12-lesson-differentiation`, I get three separate lesson plans, one per level, with my notes and the student problems together?**

No, that is the format the skill is told never to produce. Rule R1 (output structure) in the skill's math reference, part of Anthropic's k12-teacher-skills repository, requires "1 cohesive teacher-facing differentiation plan + 3 pure student-ready worksheets." The teacher plan covers all levels in one document, and the worksheets are student-only. R1 has a name for what you described: the hybrid pattern, meaning three per-level documents that each mix teacher notes with student problems. It identifies that pattern as a specific failure mode.